Where a credential goes in a direct HTTP request to the Claude API depends on its type. An access token has one place, after the word `Bearer` in the `Authorization` header, and it must stay out of `x-api-key`. A Developer API key can use the same bearer form or the optional legacy fallback, `x-api-key`. If the fallback is not set, the required header is this one:

```http
Authorization: Bearer <token>
```